`--debug` makes the Anthropic CLI (`ant`) print a command's HTTP requests and responses to stderr. Its redaction is narrow: only a fixed list of request headers is hidden, namely `Authorization`, `X-Api-Key`, `Cookie` and a few others. Request and response bodies, which can hold prompts, uploaded files and vault secrets, appear in full. So do response headers and any other request header, such as a token in `ANTHROPIC_CUSTOM_HEADERS`. Check the output before sharing it.

```sh
ant models list --format json --debug
```